Amazon Bedrock's availability list for turning off thinking through the Messages API names seven Claude models. Four are Claude Opus 4.8, Opus 4.7, Sonnet 5 and Haiku 4.5. The other three, Claude Opus 5, Haiku 5.5 and Sonnet 5.5, are restricted to `high` effort or lower. The list is shorter than that of Amazon Bedrock (bedrock-runtime), which also includes Claude Opus 4.6, Opus 4.5 and Sonnet 4.6.